Cost per task is spend divided by a task count, and for a Claude API project the two halves come from different places. How many tasks were run has to be supplied by the project's owner or read out of the application's logs. The dollar amount comes from the usage and cost reports, which `/claude-api cost-optimize` uses for a free baseline but which cannot provide that denominator.